Hidden instructions in a downloaded template, counterparty file, or emailed document can push Claude toward an action the user never wanted, an attack known as prompt injection. A risky operation waits for the user's approval before running, which gives the person a chance to read what is proposed. That request deserves close attention, most of all with externally sourced content. It is the confirmation step in the Claude for Word add-in.